`AnthropicBedrockMantle` carries the name of the endpoint that it serves: in the Anthropic Python SDK, it is the client for Amazon Bedrock's `bedrock-mantle` endpoint. The shorter name, `AnthropicBedrock`, belongs to a different path, the `InvokeModel` API on the `bedrock-runtime` endpoint. Both classes are part of the base `anthropic` package, and the `bedrock` extra provides the dependencies for either one.

```bash
pip install "anthropic[bedrock]"
```

```python
from anthropic import AnthropicBedrockMantle
```